The append-only check compares the tree size and Merkle root hash in your saved checkpoint with those in the latest checkpoint of the Access Transparency transparency log (beta, Compliance API). Two outcomes fail on the comparison alone. The first is a new tree size below the saved one. The second is an unchanged tree size paired with a root hash that differs from the saved one. A larger size is handled by verifying an RFC 9162 consistency proof.